**Q: Got a note saying "This conversation is long" in Claude Desktop on Claude for Government. Have I hit a limit? Must I stop?**

You can carry on. The note starting with **This conversation is long** reports how large the conversation is in tokens, a token being a short piece of text of roughly a word or part of one. It doesn't end the conversation.

The size is still worth knowing. Until Claude compacts the conversation (summarizes the earlier part and continues from that summary), each message you send includes the whole conversation. Longer conversations therefore use more of your allowance, and responses may be slower to start.